# Code review: `back_up_databases` for Claude Code over HTTP

The tool below uses the MCP Python SDK. It backs up three databases in turn, each taking 10 minutes, and Claude Code connects to the server at a URL. The backup functions are the team's own.

```python
@mcp.tool()
async def back_up_databases(ctx: Context) -> str:
    """Back up three databases."""
    for number in range(1, 4):
        await back_up(number)
        await ctx.report_progress(number)
    return "All three databases are backed up."
```

**Blocking: updates are too far apart.** Claude Code's idle timeout over HTTP defaults to five minutes, and the first update here comes after 10. The call will end during the first backup. A progress update restarts Claude Code's timer, so updates should be frequent enough that the timer stays nowhere near its limit. Start each backup, poll it, and report while waiting.

**Blocking for the rewrite: cap the wait.** A polling loop with no ceiling reports indefinitely when a backup stalls, which could hold Claude Code for hours.

Suggested version, with an example ceiling of 20 minutes per backup:

```python
import asyncio
from mcp.server.mcpserver import Context

@mcp.tool()
async def back_up_databases(ctx: Context) -> str:
    """Back up three databases."""
    seconds = 0
    for number in range(1, 4):
        await start_backup(number)
        waited = 0
        while not await backup_finished(number):
            if waited >= 1200:
                return f"Backup {number} did not finish in 20 minutes."
            await asyncio.sleep(30)
            waited += 30
            seconds += 30
            await ctx.report_progress(seconds)
    return "All three databases are backed up."
```

**Note.** The code reports `seconds`, not `waited`, because the reported number has to rise with every update and `waited` returns to zero for each database. With the timer resetting every 30 seconds, the 30-minute job has time to complete.